A new Claude Code plugin should begin with a flat layout, meaning a single directory for items such as commands, and be reorganized only when the need arises. Components that are related belong together, while unrelated functionality should be kept apart rather than mixed. These points, labeled "Start simple", "Group related items" and "Separate concerns", come from the organization best practices in `component-patterns.md`, which Anthropic publishes in the plugin-structure skill of the plugin-dev plugin in anthropics/claude-plugins-official.